The infringement-triage memo template in Anthropic's ip-legal plugin (claude-for-legal repository) has six sections, in this order: Posture and scope, Factor analysis, Defenses and thresholds, What cuts which way — summary, Recommended next steps, and Citation verification. Posture and scope records the party posture (senior or accused), the right at issue, the jurisdiction, the legal framework applied, the statute of limitations or laches status, and the exhibits or evidence reviewed.